In 96 of the 200 synthetic traces for the made-up Tamberwick Home support desk, the shipping subagent runs, and in every one of them it comes directly after the orders subagent. That is 100% coupling. The reason is that shipping needs the tracking id orders hands back. With two short prompts holding hardly any procedure, the pair earns the verdict `merge` (then fold) in the answer key of the support-desk example in anthropics/single-agent-loop-kit.